**Q: I assume the payroll-prep skill reads the notes on Gusto time-off requests and pays pending requests as PTO. Do I have that right?**

No on both counts. The payroll-prep skill in Anthropic's Small Business plugin pulls leave taken with Gusto's `list_time_off_requests` tool, for the pay period and with `status: approved`. Each approved day is paid as PTO (paid time off) or sick time, and not as a worked day. A request that is still pending is treated as a flag. As for the notes, the tool withholds them, and the skill tells Claude not to ask for them.